A numbered row for each spreadsheet problem, showing where it sits, how serious it is, what kind of problem it is, what is wrong and how to repair it: that is the report format Claude is told to use by audit-xls. The column headings run, in order, #, Sheet, Cell/Range, Severity, Category, Issue and Suggested Fix. This skill belongs to the earnings-reviewer agent plugin, which Anthropic publishes on GitHub in anthropics/financial-services.